"Can we get everything onto 5.2?" asks the founder of a beekeeping-records app. The app's hive summaries run on a Claude Opus model and its reminders on a Claude Sonnet model, so the developer goes looking for a 5.2 of each.

Neither family has one among current Claude models. Versions 5.1 and 5.2 exist only for Fable and Mythos: `claude-fable-5-1`, `claude-fable-5-2`, `claude-mythos-5-1` and `claude-mythos-5-2`. All four offer a 1M-token context window and 128K max output, and the two Mythos models are limited to verified organizations. Using version 5.2 therefore means changing family, to `claude-fable-5-2` for an organization that is not verified. Staying with Opus and Sonnet means choosing from their own 5-series versions, which are 5, 5.5 and 5.6, such as `claude-opus-5-6` and `claude-sonnet-5-6`. Editing the digits of an existing ID yields a guessed ID, which the Claude API answers with an error when it is incorrect.